# The customer's side: what holding your own EFS bucket involves

Your provider uses Enterprise Frontier Safeguards (EFS) on Claude Platform and has agreed that you will hold the bucket. You create the bucket, in Amazon S3 or Google Cloud Storage, along with any key. Your provider registers the bucket and later links a workspace with EFS to you.

**If you use Amazon S3.** Expect two items from your provider before you choose a region: the supported AWS regions, and a check for an AWS organization policy that blocks Anthropic. You then send back a new bucket name, its region, and your AWS account ID.

**What your provider does next.** In the Claude Console's **Connect storage** dialog, they select **Use this storage destination exclusively for one of your customers** together with your user profile, the Anthropic-approved profile that the bucket gets tied to. At the **Create in AWS** or **Create in Google Cloud** step, they pass you what the step shows.

**If you use Google Cloud Storage.** You receive the Cloud Storage setup steps, a Terraform file, and two `terraform` commands. Carry out only the Google Cloud steps, using that file and those commands. Everything else is your provider's job, and a failure should be reported to them.

Watch the folder paths as well. Other EFS pages show `<organization ID>/`, but your folders are one level deeper, under `<organization ID>/<user profile ID>/`. Use the longer prefix for:

- the access that you grant reviewers,
- `safeguards-data/slab/`,
- `review-responses/`, the folder from which Anthropic reads your responses to Safety Cases.

**When you finish.** Tell your provider that the setup ran, since their test or activation follows your confirmation.